**New to the Claude Tag API here. I retried a request to add a credential and got a 409 saying one already exists. Did I break something?**

Probably not. After a resend, the existing credential is usually the one that your first request created, and no further step is needed.

The code is `credential_already_exists`. The Claude Tag API (a beta for Claude Enterprise organizations) returns it with status `409` when another credential in the Bundle has identical `allowed_hosts` and `path_prefixes`. You'll find that credential's ID in `error.details.credential_id`.

Be more careful if you see this error without having resent anything. Read the existing credential before making changes, since it may contain a secret that someone else stored, and you have no way to restore that secret.